A data engineer is writing a job that builds an index of her company's Claude conversations. She wants to narrow the results to a subset, and she needs to know the order they arrive in, including what happens when two records share a timestamp.

The list endpoint in Anthropic's Compliance API defines both:

```
GET /v1/compliance/apps/chats
```

It lists chat metadata with filtering capabilities for targeted compliance review. Results are sorted chronologically, time ascending, by the `order_by` key, so earlier chats come first. When two chats tie on that key, the tie is broken by id. Her job can rely on that ordering when it writes rows. The endpoint returns metadata about chats; the message history of a particular chat comes from `GET /v1/compliance/apps/chats/{claude_chat_id}/messages`.